A volunteer maintaining a food bank's inventory system asks a coding assistant what `restock.py` does with expired items. The answer sounds right, but the log shows that the file was never opened.

Claude's latest models (current ones such as Claude 4.6 and later) are less prone to hallucinations and give more accurate, grounded answers based on the code. To push further in that direction in agentic coding, add Anthropic's sample prompt, wrapped in `<investigate_before_answering>` tags:

```text
<investigate_before_answering>
Never speculate about code you have not opened. If the user references a specific file,
you MUST read the file before answering. Make sure to investigate and read relevant
files BEFORE answering questions about the codebase. Never make any claims about code
before investigating unless you are certain of the correct answer - give grounded and
hallucination-free answers.
</investigate_before_answering>
```

It directs Claude to read `restock.py` first because the volunteer named it, and to read the relevant files before answering broader questions about the codebase.